Staff at a marketing agency on the Claude Team plan tell their IT lead that Claude never offers to use their saved logins, although everything is installed on their Macs. The IT lead holds the Owner role and wants to fix it.

The missing piece is an organization setting. 1Password for Claude, the beta feature that lets Claude sign in with logins stored in 1Password, is off by default for Team and Enterprise organizations. To enable it:

1. Sign in to Claude with an Owner or Primary Owner account.
2. Go to **Organization settings > Claude in Chrome** (https://claude.ai/admin-settings/browser-extension).
3. Toggle on **Enable for your team** if it isn't already on.
4. Toggle on **Password managers**.

Eligible users then see the options for connecting 1Password. The feature works with Claude Desktop on macOS and requires Claude in Chrome.